**What keyword arguments does the Python client for Claude on Amazon Bedrock accept for AWS setup, and where does it look when I skip the region?**

Import `AnthropicBedrock` from the `anthropic` package and pass these arguments as needed:

```python
from anthropic import AnthropicBedrock

client = AnthropicBedrock(
    aws_access_key="<access key>",
    aws_secret_key="<secret key>",
    aws_session_token="<session_token>",
    aws_region="us-west-2",
)
```

`aws_session_token` is for temporary AWS credentials. When `aws_region` is missing, the Python SDK first reads the `AWS_REGION` / `AWS_DEFAULT_REGION` environment variables. Next it tries the region configured for your boto3 session or AWS profile, which includes `~/.aws/config`. If none of those produces a region, it raises `ValueError`.